An engineer at a museum plans to send scanned catalog cards to Claude through Amazon Bedrock and has been guessing how much of each request a picture takes up by looking at its file size. The number to look at is the pixel dimensions. Images count as tokens, and the Claude Academy course "Claude with Amazon Bedrock" gives this formula:

```
tokens = ⌈width / 28⌉ × ⌈height / 28⌉
```

The brackets ⌈ ⌉ mean rounding up to the next whole number, separately for width and height. A card scanned at 1400 × 840 pixels gives 50 × 30 = 1,500 tokens. A 1000 × 1000 scan gives 35.7 per side, rounded up to 36, so 36 × 36 = 1,296 tokens. The engineer can run this calculation on each scan's width and height to estimate the tokens it will count as.